With the `interleaved-thinking-2025-05-14` beta, which lets extended thinking continue after tool results on models where interleaving works, `budget_tokens` can't exceed the model's context window. The Claude API answers a larger budget with a 400 `invalid_request_error`:

```text
`thinking.budget_tokens` should not exceed maximum possible tokens in the context window.
```

Lower the budget to the context window size or less.